**Setting up Claude for a nonprofit: the "once" pattern**

The Claude Academy tutorial "Claude for nonprofits in action: getting started" is built around one instruction: "Tell Claude where things live, once." A user has Claude learn where the organization keeps everything a single time, and later tasks draw on what Claude learned.

The tutorial shows the pattern through an operations lead who is new to Claude. Her opening request is about the organization as a whole, not about a particular document or deadline. She asks Claude to learn where her organization keeps everything.

Claude gathers that knowledge by asking. In the tutorial, it answers her request with a few quick rounds of questions. The work is therefore shared: the operations lead starts the process and supplies the answers, while Claude poses the questions.

The result of the exchange is what the tutorial calls the map, meaning Claude's record of where the organization keeps everything. At the end of setup, Claude saves this map to memory. Saving is the step that gives the word "once" its meaning, because a map held in memory is available for work that arrives later, and the operations lead has already done the explaining by then.